# Worked example: tightening unattended work in Code sessions

An administrator of Claude Desktop on 3P wants Code sessions, which run Claude Code inside the app, to do less without supervision and to stay within a token allowance. She works through four requirements.

*No recurring jobs.* She sets `scheduledTasksEnabled` to `false`. Scheduled tasks no longer start in either tab, and Code sessions begin without Claude Code's in-session scheduling tools, so `/loop` cannot set up recurring work. Code hides its list of scheduled tasks. One developer still sees an old task, which is expected: tasks saved on the device stay in the list until the user deletes them.

*No bypass permissions mode.* She sets `disableBypassPermissionsMode` after confirming that every machine runs Claude Desktop 1.46388.1 or later, which the key requires. The mode disappears from the app's choices, and any session requesting it is started in a stricter permission mode, independent of how Claude Code managed settings are ranked. A separately deployed Claude Code managed-settings file with `permissions.disableBypassPermissionsMode` set to `"disable"` would have removed the mode too.

*A decision on Auto mode.* The key for this is `autoModeEnabled`. She leaves the mode on and asks the team that deploys Claude Code managed settings to leave it alone, since their file can also turn Auto mode off.

*A spending ceiling.* She sets `inferenceMaxTokensPerWindow` and `inferenceTokenWindowHours`. The resulting token budget is a single pool for chats, tasks and Code sessions, so tokens spent in chat reduce what remains for coding. The app enforces it before each turn and also while a turn is running.